A newly appointed head of information security worries that her team will be seen as the group that slows everything down when engineers ask for AI coding help. DoorDash's rollout of Claude Code, as co-founder and CTO Andy Fang described it to Anthropic's Boris Cherny in Office Hours, included security from the start. Fang traced the results back to executive leadership support and a partnership among IT, security and engineering. The partners aimed to get people access to tools as quickly as possible, to avoid being stringent on budgets at first, and to optimize for letting people explore. When Cherny, who created Claude Code, said "security is not negotiable," Fang agreed. He said the security team was very much in the loop, moved quickly with the industry, and kept its eyes on the types of tools people were getting access to.